Where inference took place and how many server tool requests were made are both reported in the usage data of a Claude beta Messages API request. The geographic region of inference comes as a string or null. The count of server tool requests comes as a `BetaServerToolUsage` object or null. Within `BetaUsage`, the region is found under `inference_geo` and the server tool count under `server_tool_use`.

```
server_tool_use: BetaServerToolUsage or null
inference_geo: string or null
```